# Questions and answers: surprises after updating to Claude Code 2.1.319

Each answer describes a change from the Claude Code release of November 6, 2026 (version 2.1.319).

**My session has an ask rule for this exact command. Why was it refused with no prompt?**
An ask rule normally produces a permission prompt, and a deny rule refuses a call. For Bash and PowerShell, the release changed the case where a broader deny rule also covers the command named by the session's exact ask rule: Claude Code refused it and did not ask.

**I interrupted Claude with a new message, and my PostToolUse hook still ran. Is that expected?**
Yes. PostToolUse hooks were changed to fire on tool calls that complete after a new message interrupts the turn. They were allowed as long as 10 seconds to finish.

**Can Claude still list or start the shortcuts I saved in the Chrome extension?**
The tools that did so, `shortcuts_list` and `shortcuts_execute`, were taken out of Claude Code's built-in Claude in Chrome tools in this release.

**Where is the file with my `javascript_tool` result?**
There may be none. For Claude in Chrome, `javascript_tool` results up to 60,000 characters long started remaining in the conversation instead of being written to a file.

**Why doesn't this link in VS Code open my browser?**
Check where it points. Links in Claude's replies that lead to Claude sign-in, connector or API addresses were changed to render as text showing the address.